Word arrives from the gateway provider that it now forwards everything Claude Code needs. Oliver, a QA engineer, still has a leftover line in his environment from the weeks when it didn't, and he wonders whether to keep it:

```text
CLAUDE_CODE_AUTO_MODE_SERVER=0
```

He should remove it. In Claude Code's auto mode, a classifier checks actions such as shell commands and network requests before they run, and this variable can turn the server's checks off. Once the gateway passes those server-side checks through, Oliver deletes `CLAUDE_CODE_AUTO_MODE_SERVER=0`, and new sessions then use the server's checks again. He starts a new session to get them.

The variable also doesn't belong in the team's long-term setup scripts. `CLAUDE_CODE_AUTO_MODE_SERVER` is a temporary setting and may be removed in a later release.